**Quick one: are my study responses kept separate from the rest of my account data at Anthropic?**

Not necessarily. The Supplemental Anthropic Interviewer Privacy Policy allows Anthropic to combine Study Participation Data with other data from your account, and the purpose it gives for this combination is aggregated analysis. Study Participation Data is what Anthropic collects when you take part in one of its research studies, surveys, or interviews, such as Anthropic Interviewer: your responses, survey or study metadata, associated account data, and participation metadata like timestamps and session identifiers. Some account data is already part of that set, and further data from your account may be joined to it for the aggregated analysis.